Claude Code v2.1.195 made three reliability changes to agent view, the research-preview screen for background sessions. In-flight background work began carrying over when a session was backgrounded on Windows too. Attaching to a stopped session, which means entering its full conversation, switched immediately instead of showing a blank screen for up to five seconds. The supervisor, which manages background session processes, began exiting and releasing its lock on its own when it could not accept connections.